**What goes in `audience` on an Anthropic federation rule for Entra tokens? I request the token for `api://<APP_ID>`, so I assumed that.**

Use whatever the decoded token shows in `aud`, character for character. A federation rule in Workload Identity Federation for the Claude API decides which incoming tokens may be exchanged, and its `audience` must equal the Microsoft Entra token's `aud` claim exactly. For v2.0 tokens, that value is the client ID GUID of the app registration you created in your tenant to represent the Claude API audience. The `api://<APP_ID>` form is the resource you name when requesting the token, while the rule takes the bare client ID:

```json
"match": {
  "audience": "<APP_ID>",
  "claims": {
    "oid": "9f8e7d6c-1a2b-3c4d-5e6f-...",
    "tid": "<TENANT_ID>"
  }
}
```